Creating, updating or removing a Zoom Information Barrier policy falls under a write permission, while listing policies or getting one by ID falls under a read permission. Each comes in an admin form and a master form, and all are filed in the Meeting category of classic OAuth scopes. The Zoom plugin in anthropics/knowledge-work-plugins names the read pair `information_barriers:read:admin` and `information_barriers:read:master`, and the write pair `information_barriers:write:admin` and `information_barriers:write:master`.